**Hiding or showing image thumbnails in Ghostty and Kitty**

Ghostty and Kitty users who run Claude Code with fullscreen rendering can decide whether image thumbnails appear. From v2.1.346 on, the switch is an environment variable named `CLAUDE_CODE_IMAGE_THUMBNAILS`: choose `1` to see thumbnails and `0` to remove them. Putting it under the `env` key of `~/.claude/settings.json` applies the choice each time `claude` runs:

```json
{
  "env": {
    "CLAUDE_CODE_IMAGE_THUMBNAILS": "1"
  }
}
```